`claude plugin validate`, the Claude Code command for validating plugin files, began accepting more keys in version 2.1.120. In `marketplace.json` it accepts `$schema`, `version`, and `description` at the top level. In `plugin.json` it accepts `$schema`. The two files gained different sets of keys: three for the marketplace file and one for the plugin file.

```bash
claude plugin validate
```